# Tunnels, tunnel tokens and tunnel certificates in the Anthropic Rust SDK

The Anthropic Rust SDK (anthropic-sdk-rust) places tunnels in its beta namespace. A tunnel is represented by `BetaTunnel`, its token by `BetaTunnelToken` and each of its certificates by `BetaTunnelCertificate`. Every method takes a params struct, and awaiting the call produces the method's return type.

Four methods on `client.beta().tunnels()` deal with the tunnel record itself. `create(TunnelCreateParams)` sends `POST /v1/tunnels`, and `retrieve(TunnelRetrieveParams)` sends `GET /v1/tunnels/{tunnel_id}`. `archive(TunnelArchiveParams)` posts to `/v1/tunnels/{tunnel_id}/archive`. Each of these three yields a `BetaTunnel`. The fourth, `list(TunnelListParams)`, sends `GET /v1/tunnels` and yields `Page<BetaTunnel>`. Tunnels have neither an update method nor a delete method.

Two further methods on the same accessor work with the token. `reveal_token(TunnelRevealTokenParams)` calls `POST /v1/tunnels/{tunnel_id}/reveal_token`, and `rotate_token(TunnelRotateTokenParams)` calls `POST /v1/tunnels/{tunnel_id}/rotate_token`. Revealing is a POST just as rotating is, and both calls give back a `BetaTunnelToken` instead of the tunnel.

Certificates sit one level down, behind `client.beta().tunnels().certificates()`:

| Method | Endpoint | Returns |
| --- | --- | --- |
| `create(CertificateCreateParams)` | `POST /v1/tunnels/{tunnel_id}/certificates` | `BetaTunnelCertificate` |
| `list(CertificateListParams)` | `GET /v1/tunnels/{tunnel_id}/certificates` | `Page<BetaTunnelCertificate>` |
| `retrieve(CertificateRetrieveParams)` | `GET /v1/tunnels/{tunnel_id}/certificates/{certificate_id}` | `BetaTunnelCertificate` |
| `archive(CertificateArchiveParams)` | `POST /v1/tunnels/{tunnel_id}/certificates/{certificate_id}/archive` | `BetaTunnelCertificate` |

Every certificate path contains the `{tunnel_id}` of the parent tunnel. Like tunnels, certificates can be archived, and the SDK has no method that deletes one.